**Q: Scopes for adding and removing a number on a Zoom Phone SMS campaign?**

Both operations use the resource `sms_campaign_number` with different actions, according to the granular OAuth scopes reference that ships with the Zoom plugin for Claude in the anthropics/knowledge-work-plugins repository.

"Assign a phone number to SMS campaign" takes the `write` action: `phone:write:sms_campaign_number:admin` or `phone:write:sms_campaign_number:master`.

"Unassign a phone number", in the SMS Campaign group, takes the `delete` action: `phone:delete:sms_campaign_number:admin` or `phone:delete:sms_campaign_number:master`.

An integration that attaches numbers to campaigns and later detaches them therefore touches two scopes, one for writing and one for deleting.